**Could someone show me the whole curl call for round two of tool use with Claude? I have the weather output and I'm unsure whether the tool definitions still need to be in there.**

Keep them. Returning a result is another POST to `/v1/messages` with the same `tools` array as the first request. Its `messages` replay the conversation in order: the original user question, then the assistant turn with its text and its `tool_use` block (Claude's call), then a user message holding the `tool_result` block (your output).

```bash
curl https://api.anthropic.com/v1/messages \
  -H "Content-Type: application/json" \
  -H "x-api-key: $ANTHROPIC_API_KEY" \
  -H "anthropic-version: 2026-10-21" \
  -d '{
    "model": "claude-opus-5-6",
    "max_tokens": 16000,
    "tools": [{
      "name": "get_weather",
      "description": "Get current weather for a location",
      "input_schema": {
        "type": "object",
        "properties": {
          "location": {"type": "string", "description": "City name"}
        },
        "required": ["location"]
      }
    }],
    "messages": [
      {"role": "user", "content": "What is the weather in Paris?"},
      {"role": "assistant", "content": [
        {"type": "text", "text": "Let me check the weather."},
        {"type": "tool_use", "id": "toolu_abc123", "name": "get_weather", "input": {"location": "Paris"}}
      ]},
      {"role": "user", "content": [
        {"type": "tool_result", "tool_use_id": "toolu_abc123", "content": "72°F and sunny"}
      ]}
    ]
  }'
```